**Worked example: planning a second server on a Claude Enterprise MCP tunnel**

A platform engineer runs a Claude Enterprise MCP tunnel stack from the Helm chart and wants Claude to reach a documentation MCP server that requires OAuth. She drafts a route, which maps a name to the server's internal URL, in the chart values:

```yaml
gateway:
  config:
    routes:
      docs: http://docs-mcp.example.corp:8080
```

Three colleagues raise questions before she applies it, and she has one of her own.

Her own question is where the route and any related proxy changes belong. Routes go under `gateway.config.routes`, and proxy changes under `gateway.config`. She keeps the Configuration reference open, since chart values and proxy settings are its subject.

The security reviewer notes that this line exposes every path on `docs-mcp.example.corp:8080` to Claude and to any process able to reach the proxy. He asks how far the tunnel's protection extends. She sends him the Security model reference, which explains both what a tunnel protects and what remains beyond that protection.

The network administrator wants to recheck the hosts against the tunnel's needs. Network requirements is the reference for him, as it documents hostnames and ports along with forward proxy settings.

The operations lead asks how long the tunnel's credentials last and how many more servers can be added. Limits and credentials answers with lifetimes and maximums. The route total has to stay at 100 or fewer, or the tunnel client can't connect.

With the questions settled, she applies the change and gives an Owner the connector URL `https://docs.abc123.tunnel.anthropic.com/mcp` and the authentication settings to choose. The Owner adds it in claude.ai under **Organization settings > Connectors**.